**"Prefer scripts for deterministic operations"**

"Prefer scripts for deterministic operations" is an authoring rule for Agent Skills that include executable code. Form validation illustrates it: the author writes `validate_form.py` and ships it in the Skill instead of asking Claude to generate validation code. Pre-made scripts are more reliable than generated code, save tokens and time, and keep behavior consistent from one use of the Skill to the next.